**Reference sheet: tools in the Norton plugin for Claude**

The Claude marketplace listing for the Norton plugin names seven tools. The identifiers appear exactly as follows:

| Tool name |
|---|
| `cybersafety_scam_check` |
| `cybersafety_threat_advisor` |
| `product_kb_support` |
| `message` |
| `email` |
| `troubleshooting` |
| `recommendations` |

Two of the names start with the prefix `cybersafety_`, one starts with `product_`, and the remaining four are single words.

**What the plugin is for.** The listing carries the tagline "Verify scams from web & email". According to Norton, the plugin adds real-time, AI-powered scam detection to conversations with Claude and is backed by the Norton Genie AI assistant.

**What a user can submit.** Norton lists five kinds of suspicious content that can be shared for instant analysis:

1. emails
2. texts
3. messages
4. images
5. links

In return, Norton says, the user gets clear cyber safety guidance meant to help avoid phishing, scams and malicious content before clicking.

**Reading the two lists together.** The words "message" and "email" show up both as tool names and, in plural form, among the content types a user can share. The listing gives the tool names alone, so the five content types and the seven tools are best remembered as two separate lists published by Norton for the same plugin.